Hardcoded paths are unnecessary in Claude Code plugin commands, because a plugin can refer to its own files in a way that holds across every installation and carries over from one system to another. For plugins made of multiple files, the command-development skill of the plugin-dev plugin considers this essential. The mechanism it recommends is the environment variable `${CLAUDE_PLUGIN_ROOT}`, which expands to the absolute path of the plugin.